Whenever the upstream booking system goes down, the hotel-availability service that Marcus maintains for Claude sends back a web error page full of markup. He is preparing a release and asks whether that behavior is acceptable.

It fails one item on the deployment checklist in the `build-mcp-server` skill, part of Anthropic's `mcp-server-dev` plugin. The checklist applies to remote streamable-HTTP MCP servers, hosted services that expose tools at an endpoint such as `/mcp`. The item reads: "Errors return structured MCP errors, not HTTP 500s with HTML bodies."

What Marcus sees is an HTTP 500 response with an HTML body, the exact form the checklist rules out. Before shipping, he changes his error handling so that failures come back as structured MCP errors, then triggers a failure on purpose to confirm the result.